The `attempt` counter in this retry pattern for the streaming beta tool runner (Claude TypeScript SDK) limits consecutive failures. It returns to 0 after each turn's `finalMessage()` resolves. The `catch` block rethrows at `attempt >= 2`, on any `Anthropic.APIError`, and on `TruncatedToolInput`, a custom error that the application throws deliberately for cut-off tool input.

```typescript
class TruncatedToolInput extends Error {}

for (let attempt = 0; ; attempt++) {
  try {
    for await (const messageStream of runner) {
      const message = await messageStream.finalMessage();
      attempt = 0;
      // check message.stop_reason here
    }
    break;
  } catch (err) {
    if (err instanceof Anthropic.APIError || err instanceof TruncatedToolInput || attempt >= 2) throw err;
    runner = client.beta.messages.toolRunner({ ...runner.params });
  }
}
```